**Timeline: The First July Run for Okonkwo Mechanical**

`okonkwo-campaign.md` is a worked example in the social-content-engine skill of Anthropic's small-business plugin (GitHub repository anthropics/knowledge-work-plugins). It traces a July social media run, from calendar to Canva designs to copy, for the sample HVAC company Okonkwo Mechanical.

**Starting conditions.** Canva Pro is connected. HubSpot is on the Starter tier, where social staging is not available, so the run will use the CSV path. A voice profile describing how owner Ray Okonkwo writes is already built and kept in `shared/voice-profile.md`.

**The calendar.** Claude looks first for an existing content calendar, finds none, and tells Ray: "Nothing on file yet, so this is the first calendar." No drafting happens until a posting rate is agreed. Sizing the rate to a four-tech shop, Claude proposes two posts a week, with a third added once that is sticking.

**Uploads, then designs.** For the Jul 15 before-and-after post, both photo uploads are polled to success and both asset IDs are recorded. Only then does Canva generation begin.

**Copy.** Claude anchors on the voice profile ahead of every caption, not only the opening one. The Jul 8 Instagram caption uses short sentences and leaves out "reach out," "we're excited" and "solutions," which are on Ray's never-do list. The Jul 11 email, with the subject "Your service plan renews Aug 1", is text only and involves no Canva design.

**Staging.** Because of the Starter plan, Claude hands over `content-calendar-july.csv` for import into Buffer or Later. Nothing publishes until Ray imports the file and schedules it, and the email is left unqueued for him to paste into his email tool.